**Decision guide: which Claude Code switch or command fits the situation**

This guide covers behavior that Anthropic's Claude Code gained in versions 2.1.113, 2.1.116 and 2.1.117.

**If you want forked subagents on an external build,** use 2.1.117, which made this possible, and set the variable below.

```bash
export CLAUDE_CODE_FORK_SUBAGENT=1
```

**If custom command names are missing from telemetry,** the cause is redaction. Version 2.1.117 added `command_name` and `command_source` to OpenTelemetry `user_prompt` events for slash commands, but custom and MCP (Model Context Protocol) command names stay redacted unless `OTEL_LOG_TOOL_DETAILS=1` is set.

**If you want to see effort levels in telemetry,** look for the `effort` attribute on `cost.usage`, `token.usage`, `api_request` and `api_error`. It came in the same release and is present only when the model supports effort levels.

**If an installed plugin lacks a dependency,** there are several routes. On 2.1.117, running `plugin install` again installs what is missing rather than halting at "already installed", and `claude plugin marketplace add` auto-resolves missing dependencies from configured marketplaces. On 2.1.116, `/reload-plugins` and background plugin auto-update already installed them from marketplaces you had added.

**If you expect the CLI to run bundled JavaScript,** that ended with 2.1.113. The CLI spawns a native Claude Code binary, supplied through a per-platform optional dependency.

**If you keep files under `~/.claude/backups/`, `~/.claude/tasks/` or `~/.claude/shell-snapshots/`,** be aware that 2.1.117 brought all three under the `cleanupPeriodDays` retention sweep.